**Why did `created_at` change on a session I already exported?**

*I've always treated creation timestamps as immutable, so my dedupe key for Compliance API local sessions includes `created_at`. Now I have duplicates.*

On a local session (one that runs on a user's machine, in a Claude Enterprise organization), `created_at` is not fixed. It is the UTC time of the earliest Claude API call that is still retained, while `updated_at` is the UTC time of the last call. Retention expires calls one at a time, so `created_at` moves forward as the oldest calls pass the retention period. `updated_at` follows the most recent call and is unaffected by that aging. After the final call expires, the session stops being returned.

Drop the timestamp from your key. When you walk `GET /v1/compliance/apps/sessions/local` again in a later run, deduplicate on `id` alone.